SK Telecom (SKT) built its customer service reputation on rapid response times and on personalized support through regional call centers that accommodate different dialects and cultural nuances. Anthropic's case study on SKT's use of Claude also describes gaps the company faces. Its traditional call centers operate only 9-6 Monday through Friday, and its customers are split by age: older customers prefer phone support, while younger ones gravitate toward chat.